**Reading a 400 or 403 from a Plugin upload**

When a Claude Enterprise organization uploads a Plugin with `POST /v1/organizations/plugins` and gets HTTP 403, the body's `error.details.error_code` can be `sandbox_egress_restricted`. An HTTP 400 has three endpoint-specific possibilities in that same field: `unsupported_charset`, `cmek_key_network_blocked` or `cmek_key_disabled`. General Claude API HTTP errors remain possible too, so a client calling Create Plugin should not assume that one of these four codes is always present.